Before accepting a cheaper effort level for a Claude app, a team should run its eval several times and compare total quality against the current configuration. The repetition is needed because failures under reduced effort wander from case to case between runs, which makes inspecting individual cases misleading. Showing that pooled results over those runs are not worse is called establishing aggregate non-inferiority, and an eval-driven cost-reduction search requires it for every effort cut.